A developer's newsletter-drafting tool runs on Claude Fable 5.1, whose knowledge cutoff is June 2026 and whose price is $10 / $50 per million input / output tokens. He would like more recent knowledge and lower prices while keeping space for long archives.

Claude Opus 5.6 and Claude Sonnet 5.6 both have an October 2026 knowledge cutoff. Opus 5.6 costs $4 / $20 per million input / output tokens, and Sonnet 5.6 costs $2 / $10. Each keeps a 1M-token context window and 128K max output, and each uses always-on adaptive thinking, where the model decides how much to think, steered by effort. One default changes with the move: the effort parameter defaults to `medium` on the Claude API for these two models, whereas Claude Fable 5.1 defaults to `high`.